When choosing a model for an iOS or macOS app that calls the Claude API from the device as an attested app, the test is whether all customers can use that model. If so, the app may call it. Special-access models (Claude Mythos models are one example) and relaxed safeguards fall outside what the app can use. An organization's own access through the Cyber Verification Program, or through a program like it, does not extend to the app. App Attest applies this limit because installing the app is open to anyone.